Maintaining a homemade loop has become a chore for a build engineer at a game studio. His script checks a self-hosted environment for new agent jobs, prepares a folder, fetches skills, runs tools and tries to stop long jobs from being dropped.

The Anthropic Python SDK already packages those duties. `client.beta.environments.work.worker(...)` returns an `EnvironmentWorker`, which runs a managed agent's tools locally. It polls the self-hosted environment for work. For each session it sets up the workdir (the working directory) and the skills, runs your tools, and keeps the work item alive until the session is done.

The worker is part of the `client.beta` interface and is async only, so he creates it from an `AsyncAnthropic` client and awaits `.run()`. If another process has already claimed an item, `worker.handle_item(...)` does the same work for that single item.